**Minimal upload skeleton with imports, please**

*Writing a helper that takes any `InputStream` and uploads it through the Anthropic Java SDK. What are the steps and the packages?*

There are three steps. Wrap the content in a `MultipartField`, the class through which the SDK accepts files. Hand that field to the `FileUploadParams` builder. Then call `client.files().upload(params)`, which returns a `FileMetadata`.

```java
import com.anthropic.core.MultipartField;
import com.anthropic.models.files.FileMetadata;
import com.anthropic.models.files.FileUploadParams;
import java.io.InputStream;

FileUploadParams params = FileUploadParams.builder()
    .file(
        MultipartField.<InputStream>builder()
            .value(stream)
            .filename("document.pdf")
            .contentType("application/pdf")
            .build()
    )
    .build();

FileMetadata fileMetadata = client.files().upload(params);
```

The variable `stream` is the `InputStream` that your helper receives, and `client` is an `AnthropicClient`. `MultipartField` lives in `com.anthropic.core`, while the other two SDK classes are in `com.anthropic.models.files`.